**Q: We set `--kill-session-after-min` on our Claude Code self-hosted runner, and sessions that were simply waiting for someone to reply got killed and reported as failures. Is that intended?**

That was the older behavior. Claude Code 2.1.260, released September 3, 2026, changed the self-hosted runner's `--kill-session-after-min` flag so that a session that is only waiting on its user is released instead of being killed and reported as a failure. A released session is paused, and it is resumable on the next message.

The change applied to sessions that are only waiting on their user. If you still see those sessions killed with a failure report, confirm that you are running 2.1.260 or later.